Yesterday a lab manager told Claude, "From now on, any answer you give me should be in the form of a table," and the next reply should have come as a table, which it did. Today she opened a new chat with memory turned off, asked the same question, and got paragraphs.

This is the likely result. An instruction typed into a Claude chat should be followed inside that chat, where it remains part of the conversation. A new chat starts empty, with none of the earlier messages, and with memory off for that chat the instruction likely does not carry over. She has two options. She can return to the original chat, which still holds the table instruction, or she can add the instruction in Settings as a standing instruction so that new chats follow it.